**Q: I'm new to the Claude API. What determines how long it takes before a response even begins?**

That delay is called time to first token, or TTFT. It runs from the moment you send the request to the moment the response starts. The first token counts even when it is part of the model's thinking and not text for the user.

TTFT has two parts. One is a floor that depends on which Claude model you call. The other is the time spent reading whatever portion of your prompt isn't cached. So for a given model, the floor is set, and the uncached part of the prompt is what adds to it. Caching more of the prompt targets that second part, though you need a measurement to see how many seconds it saves.